`workflow_run.status_idle` and `workflow_run.status_ended` are Claude Managed Agents (beta) events for sessions whose agent has dynamic workflows turned on. The idle event means the workflow run was paused, for example on reaching the session's budget, although a pause caused by an interrupt might not send it. The ended event means the run is over. It carries `result` (`Result` in the C# and Go SDKs), and the `type` inside it (`Type` in C# and Go) states how the run ended. Both events include `workflow_run_id`.